After spotting a worrying customer, Tunde, a collections manager at a textile mill, wants to do more than read about the risk. He wants to set that account apart in its own group and attach alerts to it without leaving his AI assistant.

D&B Finance Analytics lets users take action on a portfolio from Claude. Its marketplace listing gives this example: "Create a folder named [Folder Name], move [Company Name] to the folder and assign Alert Profile [Alert Profile Name] to the folder." The single request has three steps: create the folder, move the company into it, and assign an Alert Profile, identified by its name, to that folder. Tunde fills in the three brackets with his own names. The listing's tools include `list_folders` and `manage_folder`, and the product requires a D&B Finance Analytics license.